**New to multi-turn chat here. After `client.Beta.Messages.New` returns in Go, how does Claude's answer get into the next request?**

Call `.ToParam()` on the response and append the result to your messages. This step is called the round-trip: the response from one Claude API call becomes part of the conversation history that you send on the next call.

```go
resp, err := client.Beta.Messages.New(ctx, params)
if err != nil {
    log.Fatal(err)
}

params.Messages = append(params.Messages, resp.ToParam())
```

In this code `params` is an `anthropic.BetaMessageNewParams`, and its `Messages` field is a `[]anthropic.BetaMessageParam`. If you go looking for a constructor named `NewBetaAssistantMessage`, you won't find one, because the Anthropic Go SDK doesn't have it. The same `.ToParam()` line is what you use when the beta compaction feature is enabled.